**`Anthropic.Beta.BetaToolUnion` in the Claude TypeScript SDK**

`Anthropic.Beta.BetaToolUnion` types the `tools` array, wait tool included, when a TypeScript async tools program calls `client.beta.messages.create`. That call is needed only for a beta feature such as server-side `fallbacks`, never for async tools themselves, which answer slow calls as running and finish them later. The program's remaining types become `Anthropic.Beta.BetaMessageParam`, `Anthropic.Beta.BetaToolResultBlockParam` and `Anthropic.Beta.BetaContentBlock`.

```typescript
const tools: Anthropic.Beta.BetaToolUnion[] = [
  { type: "wait_20261101", name: "wait", max_wait_seconds: 600 },
];
```